`toolset_name` is mandatory on every `tool_result` that answers a member tool (an individual action such as `type`) of Claude's `computer_toolset_20260801` toolset, and its value must be `"computer"`. The Claude API rejects a result that omits the field. It also rejects a result naming a toolset other than the one on the matching `tool_use` block.

```json
{
  "type": "tool_result",
  "tool_use_id": "toolu_01Ppr3sZ3TnE9m6VUu4RyH2K",
  "toolset_name": "computer",
  "content": [{ "type": "text", "text": "OK" }]
}
```